`skills/oauth/references/granular-scopes.md` is a reference file in the OAuth skill of the Zoom plugin, which lives at `partner-built/zoom-plugin` in Anthropic's `knowledge-work-plugins` GitHub repository. Titled "Granular OAuth Scopes", it consists of tables that pair each Zoom API endpoint with the granular OAuth scopes listed for it, grouped by product area such as Zoom Account, Zoom Billing and Zoom Calendar. The file credits its content to Zoom's developer documentation at `https://developers.zoom.us/docs/integrations/oauth-scopes-granular/`.